A performance scorecard for Facebook and Instagram, built with stable metrics, breakouts, and freshness, is the output of one skill for Meta advertisers in the Claude marketplace. The skill comes from Automations.app as part of the plugin Meta Ads Skills - Automations.app, where its identifier is meta-ads-cross-platform-reporting.